**Q: I've been going back and forth between Blueprint and C++ for a Zoom meeting feature in my Unreal project. If I see a function or node mentioned somewhere, can I just assume it's there for me?**

Check first. The partner-built Zoom plugin in anthropics/knowledge-work-plugins has a join/start pattern for the Meeting SDK on Unreal, and it lists a set of Blueprint/C++ guardrails. The first guardrail is to confirm that the node or function exists in the selected wrapper mode. The wrapper is the layer that Unreal code uses to call the Meeting SDK. Before you build on a Blueprint node or a C++ function, verify that the mode you selected actually includes it.